**A member clicks Connect in Claude Desktop and gets "Connection to server failed. You can try again." Where do I start?**

For a Claude for Government connector, check three things first:

1. The member's device can reach the MCP server's address. Claude Desktop connects to it directly from each device.
2. The app you registered with the sign-in provider lists the redirect URI. Claude Desktop's is `http://127.0.0.1:53280/callback`, and a registration with another port or `localhost` needs **Callback port** or **Callback host** set to match.
3. No other program on the device is using the callback port.

These are the first checks, and other sign-in causes are possible if all three pass.